**The fallback model answered as though it never saw the chart my MCP tool returned. No error anywhere. What happened?**

That's a known gap in the server-side fallback beta on the Claude API. Once a fallback model takes over from one that refused, images from MCP tools are left out, and nothing flags it as an error.

Two other kinds of context also stay behind. Prompt caches belong to a single model, so the fallback model can't read what the first model cached. With preserved thinking, any thinking blocks that the fallback model can't read are set aside, and it answers without them. Keep all three in mind before adding `fallbacks` to requests that depend on MCP images, cache reads, or earlier reasoning.